A freelance developer is building a scheduling tool on top of Zoom and wants one place that tells her which permission each API call needs, instead of reading page after page of documentation. The Zoom plugin, a partner-built Claude plugin in Anthropic's knowledge-work-plugins GitHub repository, carries such a lookup. Its oauth skill includes a granular OAuth scopes reference at `skills/oauth/references/granular-scopes.md`. The file is a set of tables, grouped by Zoom product and feature, in which each row pairs a Zoom API endpoint with its granular scopes, the fine-grained permission names listed for it. The row for getting a meeting, for instance, lists `meeting:read:meeting` and `meeting:read:meeting:admin`, and a second row adds `meeting:read:meeting:master`. The reference cites Zoom's developer documentation at developers.zoom.us/docs/integrations/oauth-scopes-granular as the origin of its tables.